An operations contractor is adding two buttons, "Remove" and "Put away", to a console that manages her client's environments on the Claude API. She has wired both to a single handler and assumes they send the same request and get the same response.

They don't. The beta `client.beta.environments` namespace in the Anthropic TypeScript SDK has a separate method for each action:

```ts
client.beta.environments.delete(environmentID, { ...params });
// DELETE /v1/environments/{environment_id}
// -> BetaEnvironmentDeleteResponse

client.beta.environments.archive(environmentID, { ...params });
// POST /v1/environments/{environment_id}/archive
// -> BetaEnvironment
```

"Remove" should call `delete`, which uses the DELETE verb and returns `BetaEnvironmentDeleteResponse`. "Put away" should call `archive`, which posts to the `/archive` path and returns a `BetaEnvironment`. Both take the environment ID first, but her handler has to treat the two return types separately.